A code review at a crop-monitoring company catches a mistake: yesterday's script told Anthropic about a planned Google Cloud Storage bucket using the staging project's number instead of the production one. No Claude workspace uses the bucket yet, and the author goes looking for a way to edit that single value.

For customer-owned storage in Enterprise Frontier Safeguards (beta), the correction is a replacement. The registration created an External Storage, Anthropic's record of the bucket, whose `provider_config` holds `type`, `project_number`, `bucket_name` and `region`. To change one of those fields before any workspace uses the bucket, delete the External Storage and register the bucket again with the right values. In the Python SDK, registering again means another call to `client.beta.organization.external_storage.create` with the corrected `provider_config`. The script should then carry the `id` from that new response into the later setup steps.